Scheduled deployments, the part of Claude Managed Agents that starts agent sessions on a recurring cron schedule, are in beta on every model. Using them requires the beta header `managed-agents-2026-04-01`. Three platforms offer the feature, each with beta status: the Claude API, Claude Platform on AWS, and Claude Models on Google Cloud (Anthropic managed).